# How to prepare a Zoom Web SDK issue for Zoom support

The `general` skill of the Zoom plugin, kept under `partner-built/zoom-plugin` in Anthropic's knowledge-work-plugins GitHub repository, includes a reference titled "SDK Logs & Troubleshooting". It covers collecting Zoom SDK logs, which are used to diagnose problems during development and to back up escalations to Zoom support. For a web integration, its guidance comes down to four steps.

**1. Check the official instructions.** The reference says to always consult Zoom's own log retrieval guides for the most up-to-date procedure:

- Video SDK: https://developers.zoom.us/blog/vsdk-log-retrieval-instructions/
- Meeting SDK: https://developers.zoom.us/blog/msdk-log-retrieval-instructions/

When these URLs are unavailable, search for "zoom sdk log retrieval".

**2. Turn on detailed logging.**

```javascript
// Enable verbose logging
ZoomMtg.setLogLevel('verbose');

// Or for Video SDK
client.init('en-US', 'CDN', { debug: true });
```

**3. Capture the Web Tracking ID.** This identifier helps Zoom support trace a session, and the reference calls it essential for investigating Web SDK issues. Open the browser's DevTools and go to the Network tab. With Meeting SDK Web, look for the request that begins `info?meetingNumber...`. With Video SDK Web, look for the one that begins `lsdk?topic...`. Click the request, view its Response Headers and copy the value of `x-zm-trackingid`. An example header looks like this:

```
x-zm-trackingid: v=2.0;clid=us04;rid=WEB_abc123xyz...
```

**4. Ask for help.** Open a support ticket at https://devsupport.zoom.us/ or post on the Developer Forum at https://devforum.zoom.us/. In either place, include the tracking ID along with the relevant logs.